**Questions Developers Ask About Changing System Instructions in Claude Managed Agents**

*Can the system prompt be edited after a session starts?*
No. The `system` field on the agent definition sets the top-level system prompt, and it stays fixed for as long as the session exists.

*How does new system-level guidance reach a session that is already underway?*
The application sends a `system.message` event. Its content is privileged system-level context, appended to the session's system context as a `role: "system"` turn. The original prompt is not replaced; the new text is added after it.

*How long does the added text stay in effect?*
It governs the turn it accompanies and every turn that follows. That makes it a fit for anything meant to shape behavior from that point on: a different persona, revised constraints, or context fetched at runtime, such as the user's timezone.

*Which models accept the event?*
Support is gated by model. The event works on Claude Fable 5.2, Claude Fable 5.1 and Claude Fable 5; on Claude Mythos 5.2, Claude Mythos 5.1 and Claude Mythos 5; on Claude Opus 4.8 and later; on Claude Sonnet 5.5 and later; and on Claude Haiku 5.5. Claude Sonnet 5 does not support it.

*My agent delegates to subagents on other models. Do they all need support?*
Only the agent's primary model is checked. A `system.message` lands on the primary thread alone, so the models behind subagents play no part in the check.

*What happens when the primary model lacks support?*
The event is rejected with a validation error named `model_does_not_support_mid_conversation_system`. An agent whose primary model is Claude Sonnet 5 gets this error even if its subagents run on Claude Opus 4.8.